If the `? for shortcuts` hint or the voice dictation hint `hold space to speak` has disappeared from the Claude Code footer while the built-in footer badges are still there, a custom status line explains it. Claude Code hides some footer hints like these whenever a custom status line is set up. That script-driven bar gets a separate row placed above the badges, so the badges themselves remain visible.